**Two reasons the loop waits for a person**

A hill-climbing round on a Claude-powered app can pause for human approval in two ways. In one, the user has asked to see each diff with a one-line rationale before it runs, and a refusal is logged as a reverted round with the reason in `change.md`; that setting is `approve_each_round`. In the other, the patch touches a path listed in `_state.json.harness_paths`, which rules out an unattended round: the next run stops until the user reviews the diff, via `--approve-harness`.